Audit entries in Cloud Audit Logs for Claude Models on Google Cloud (Anthropic managed) are listed in your project under the `claude.googleapis.com` service. Their scope is limited to requests that pass through that service, so they can miss what happens inside the Claude Console once it has been opened. For a record of Claude Console changes, turn on the Compliance API and read its Activity Feed.